A national financial model for underserved entrepreneurs and communities, built from the data of community development financial institutions (CDFIs) nationwide "rather than borrowed from anyone else," was what Bulbul Gupta called the bigger thing her organization was building toward in June 2026. Her colleague Sachi Shenoy hoped to build an internal knowledge base with Claude, letting all staff look up historical data points or report statistics on their own. Gupta was speaking as CEO and President, and Shenoy as Chief Data Officer, of Pacific Community Ventures.